**Sample message from an authorization server's administrator to a deployment operator**

A self-hosted Claude Managed Agents deployment signs workload authorization grants (JWTs) and exchanges them for access tokens at an OAuth authorization server. The administrator's last setup step is to send the operator certain details. The values below are placeholders.

> Our side is ready.
>
> - Exact issuer URL: `https://login.example.org`
> - Token endpoint: `https://login.example.org/token`
> - Scope names: `orders.read`, `orders.write`
> - Client ID: none, as we don't require a client
>
> On network trust: no service on those ports or the MCP server's ports, such as an admin API, trusts your deployment's network.
>
> Our metadata lists that exact `issuer`, has the JWT bearer grant type in `grant_types_supported`, and gives an `https` `token_endpoint` with no query. The endpoint is on a private address, so it shares the issuer URL's host. The MCP server's metadata has `resource` set to the URL that agents call and our issuer URL in `authorization_servers`.
>
> We issue short-lived bearer tokens without refresh tokens, each with an audience that only the MCP server in `resource` accepts. Because we also issue your single sign-on tokens, we keep the `audiences` of your `auth.issuers` entry out of agents' tokens. Otherwise an MCP server could call your deployment's API.
>
> Your tests try only our `agent_id` check (`invalid_grant` expected) and our `scope` check (`invalid_scope` expected). We confirmed the rest in our configuration. A self-signed grant failed on its signature. The MCP server answered `401` to a working token with two letters near its end swapped, and to a valid token for another audience.